**I granted invoke rights on the Claude models in Bedrock for our self-hosted Claude Managed Agents server. Do the inference profiles need a grant too?**

They do. The AWS identity that signs the server's calls needs two actions, `bedrock:InvokeModel` and `bedrock:InvokeModelWithResponseStream`, and both have to cover the models you use as well as the inference profiles you use. Profiles matter even in a default setup, because the server puts `us.anthropic.` before each model ID, and the result names a cross-region inference profile.

Permissions aren't the only requirement: the models must also be enabled in the AWS account. Separately, the server reads Amazon Bedrock's model lists, which takes `bedrock:ListFoundationModels` and `bedrock:ListInferenceProfiles` on resource `*`, unless `inference.list_models` is `false`.